Five of the six Zoom Quality Management API operations inventoried by the Zoom plugin in Anthropic's knowledge-work-plugins repository are GET requests, including every one of the three Evaluations operations. The single exception adds an interaction. It is a POST to `/qm/interactions`, the same path that lists interactions when called with GET, and its operation ID is `Addinteraction`, written with a lowercase "i".